A dance studio's class-reminder writer still promises, in its `pyproject.toml`, to run on Python 3.9. The maintainer wants the newer Claude client and hopes to leave that promise alone so the change stays small.

The two goals conflict. Version 1.x of `anthropic`, the Python SDK for the Claude API, has a minimum Python version of 3.10, so a project whose floor is lower must raise it before adopting 1.x:

```toml
requires-python = ">=3.10"
```

The old floor may be recorded in more than one spot. Searching manifests, CI config, `tox.ini`, `noxfile.py`, `.python-version` and the `Dockerfile` for `requires-python`, `python_requires`, `python-version`, `py39` and `3.9` turns up each place. Once the reminder writer declares and runs on 3.10 or later, its `anthropic` requirement can move from 0.x to 1.x.